A team building an internal research assistant sends tool definitions, fixed instructions, retrieved documents and the chat so far with every request. Whenever the documents are refreshed, they would like to avoid reprocessing the tools and instructions that come first.

Prompt caching on the Claude Messages API fits when it is set up with several breakpoints. A breakpoint is a `"cache_control": {"type": "ephemeral"}` marker on a block, and four are available. The team marks the last tool definition, the instructions block, the documents block and the final user message. A document update then leaves the tools and instructions segments reusable.

This layout suits retrieval-augmented generation (RAG) applications with large document contexts, agents that use multiple tools, long conversations that must keep their context, and applications that optimize each part of the prompt independently.